A session that starts normally on a self-hosted Claude Managed Agents server and then stops making progress without any error may have reached a call that nothing is available to run. Calls to MCP and web tools don't cause this stall, since they need no worker. For calls that do need one, the fix is to have a worker polling every environment that your sessions use.